**Q: Daily brief quickstart: which tools do I need installed first?**

Two command-line tools are required for the Daily brief quickstart in Anthropic's anthropics/claude-quickstarts repository. The first is the `ant` CLI, version 2.0 or later, which the project uses to create its Claude Managed Agents resources through `ant apply`. The CLI has to be signed in, and either of two methods works: run the login command, or provide an `ANTHROPIC_API_KEY`.

```bash
ant auth login
```

The second tool is `jq`. With both in place, the quickstart moves on to creating the Slack app and a GitHub token before you run setup.